Before a Rust project can have Claude's JSON response deserialized into its own struct through Claude API structured outputs, it needs three dependencies and two features. `serde` is installed with `derive` enabled and supplies `Deserialize`. `schemars` supplies `JsonSchema`. The SDK itself, the `anthropic` crate, is installed with its `schemars` feature on. All of this comes from a single line:

```bash
cargo add anthropic schemars serde --features anthropic/schemars,serde/derive
```